Priya runs a small tutoring company whose phone app was written in React Native, a framework for building mobile apps. Her students leave the app to attend lessons, and she asks her developer whether the video lessons could happen inside it instead.

Her developer can turn to the partner-built Zoom plugin for Claude, kept in the GitHub repository anthropics/knowledge-work-plugins. The plugin helps with planning, building and debugging Zoom integrations, and it includes a use-case guide titled "React Native Meeting Embed". That guide is written for this need: Zoom meetings inside a mobile app built with React Native.

The file is at `partner-built/zoom-plugin/skills/general/use-cases/react-native-meeting-embed.md`. It says when the flow applies, names the two skills to chain, lists a four-step typical flow, and points to references on the token model and the join pattern.